**Three ways a Claude Tag setting gets its value**

Claude Tag settings can be stored at more than one settings level, such as the organization's Slack defaults, a workspace or a channel. The `anthropic_beta_claude_tag_slack_workspaces` data source, part of the public-beta Anthropic Terraform provider, reports six settings for each Slack workspace, and they follow three different rules.

| Setting | What it controls | Rule |
|---|---|---|
| `enabled` | Whether Claude is on | Nearest level that sets it decides |
| `environment_id` | Where Claude's sessions run | Nearest level that sets it decides |
| `guest_policy` | What Claude does in a channel while a Slack guest is in it | Nearest level that sets it decides |
| `model` | The model Claude uses | Nearest level that sets it decides |
| `instructions` | Instructions for Claude | Text from all levels that set it is joined |
| `reply_mode` | How Claude takes part in a channel | Stored by a channel only |

**Nearest level wins.** Four of the six settings take a single value from the closest level that provides one. The `model` setting shows the pattern: it holds either a model identifier or the name of a model line, and when no level sets it at all, Claude uses the product's default model.

**Levels add up.** `instructions` behaves differently. A nearer level does not replace a broader one. The text of every level that sets instructions is joined together, with the broadest level's text first.

**No inheritance.** `reply_mode` is one of `always_awake`, `automatic`, `mention_only` or `thread`. Only a channel stores a reply mode, and no settings level passes one on, so the attribute is always null on a workspace.